**Can my program ask Anthropic which Claude models exist, or is that something only a human can look up?**

Your program can ask directly. The Claude API includes a Models API, whose endpoint lists the available Claude models together with their details:

```
GET /v1/models
```

The request goes to `https://api.anthropic.com`, the same base address as the rest of the Claude API. A startup check, for instance, could call this endpoint and confirm that the model named in your configuration appears in the list before the application begins sending messages. The Models API is not among the beta APIs, which are Agents, Sessions and Environments.